Maintenance reports for a wind farm are exported from a desktop application by an agent built on `computer_20251124`. The operator wants to evaluate Claude Fable 5.2 on Claude Platform on AWS and Claude Mythos 5.2 elsewhere, and its developer needs to know which desktop-control code to bring.

The computer toolset is the form to bring. Both models take it wherever computer use is offered, and for Claude Fable 5.2 that includes Claude Platform on AWS:

```json
{"type": "computer_toolset_20260801"}
```

The earlier tools are mostly closed off. Claude Fable 5.2 and Claude Mythos 5.2 reject `computer_20251124` on every platform except Amazon Bedrock, so the existing request fails on Claude Platform on AWS. They reject `computer_20250124` on all platforms, Amazon Bedrock included. The toolset is GA, takes no beta header, and can't share a request with `computer_20251124`.